**Where the subagents come from when a session starts**

A team of a lead, a reviewer and a test writer starts from one session that names only the lead. In Claude Managed Agents (beta), the reviewer and test writer are already recorded in the lead's `subagents.predefined_agents`, and the lead hands them work when it needs to. It may also create inline (unsaved) agents, provided those haven't been disabled. Amazon Bedrock doesn't support the `multiagent_20261001` type behind these settings. The Python SDK call that begins the session is `client.beta.sessions.create`:

```python
session = client.beta.sessions.create(
    agent=lead_agent.id,
    environment_id=environment.id,
)
```